**Is there a worked example of getting Claude to answer from data I already keep in Pinecone?**

Yes. The Claude Cookbook has a Python notebook called "Retrieval-augmented generation using Pinecone," written by Alex Albert and published on February 18, 2024. It shows how to connect Claude with the data in a Pinecone vector database for retrieval-augmented generation and semantic search.

Retrieval-augmented generation (RAG) is the technique of fetching relevant information from a database and having Claude use it to answer a question. Semantic search is the retrieval side: a natural language question is matched against stored texts that are similar in meaning. The notebook demonstrates both with Amazon product descriptions as sample data and Voyage AI's embedding model to turn text into vectors.